Ten moves into a review, a chess student asks the coaching bot, "Do you remember my weak openings?" The developer's idea is to plug in the student's saved notes at that moment, in the session that is already running. Claude Managed Agents (beta, header `anthropic-beta: managed-agents-2026-04-01`) does not allow that order. A `memory_store` resource attaches only when the session is created, so it belongs with CreateSession (`POST /v1/sessions`). AddResource (`POST /v1/sessions/{session_id}/resources`) handles `file` and `github_repository` resources and cannot add a memory store afterwards.

The coaching site therefore has to work out which student it is serving first, then create the session with the store attached. If the site later moves to a self-hosted environment, `memory_store` is the only resource type accepted there, and the create-time rule still holds.